An agent can stop on an error while its session still reports `running`. For Claude Managed Agents sessions with async tools (beta, header `managed-agents-2026-04-01`), this is normal: the agent's scripts survive many errors and stay open. An interrupt sent to the agent ends them. Look to open scripts as the explanation when the status stays `running` after a `session.error` event on the stream.